To stop a seating-chart agent from overspending, a ticketing company's developer wrote a watchdog thread that estimates cost and kills the job near twenty-five dollars. The estimate drifts, and the half-built chart is thrown away with every kill.

Claude Managed Agents enforces such a ceiling itself through a session budget, passed at creation. In the Python SDK:

```python
session = client.beta.sessions.create(
    agent=AGENT_ID,
    environment_id=ENVIRONMENT_ID,
    budget={
        "type": "limit",
        "max_list_cost": {"amount": "2500", "currency": "USD"},
    },
)
```

`AGENT_ID` and `ENVIRONMENT_ID` identify an agent and an environment created beforehand. The amount is in minor units, meaning cents, so `"2500"` is $25.00 and not $2,500. The cap applies to list cost, the session's consumption priced at public list rates. On reaching it the session pauses with history and sandbox intact, although the model request that crosses the cap still completes.